The Claude Enterprise plan is an offering that Anthropic announced on September 10, 2024, in a post titled "Claude for Enterprise." Its stated aim is to help organizations securely collaborate with Claude using their internal knowledge. Anthropic also described the plan as helping organizations drive cross-functional collaboration with AI at scale. According to the announcement, an organization that wants to get started with the plan does so by contacting Anthropic's sales team.